The Airtable connector is an entry in the Claude marketplace on claude.com, where it carries the tagline "Bring your structured data to Claude". Its stated role is to bring operational data and context held in Airtable into the flow of a user's Claude conversations. The marketplace page also refers to the product as Airtable for Claude and offers an "Add to Claude" link.